Live translation counts toward a user's regular Claude usage limits. The feature lets two people who speak different languages share one phone while Claude shows each translation on the screen and speaks it aloud. It is in beta on the Pro, Max, and Ultra plans, in Claude for iOS (iPhone only) and Claude for Android, and a session on any of those plans draws on the user's ordinary limits.